The log stays quiet: you have rerun `docker compose logs --since 1h mcp-proxy` for 2 minutes, and no `TLS certificate reloaded` line carries a time later than the setup run. For an MCP tunnel in Claude Enterprise on Docker Compose that is moving to a certificate authority (CA) that setup added, that is the point to stop checking. The remedy covers two containers, the proxy and the tunnel client, and it is to create both again. On a research preview tunnel, this guidance holds only for release 3.0.0 or later.